Two brothers maintain a bedtime-story app on the Claude API and disagree about automated tuning. The older one wrote the prompt and wants a say in each edit. The younger one would rather let a handful of attempts run during lunch and then look.

Each has a matching mode in the `/claude-api hillclimb` workflow, the loop that changes an app, reruns its eval and compares scores. For steering every individual change, the fit is "one round at a time": the workflow proposes a change, runs the eval, reports, and asks again. The recommended mode, "until plateau", suits him less, because it keeps going autonomously until gains flatten or a guardrail metric regresses.

The younger brother wants "N rounds". He types a number, say 4, and the workflow runs that many rounds, reports, and asks whether to continue.